**How long should a plugin upload retry loop keep going?**

My script checks whether a failed Claude Platform Plugins API upload was stored and resends when it wasn't. The server keeps returning 5xx. How fast should I retry, and when do I quit?

**Answer:** Wait with backoff between uploads, and choose your own limit. Once you reach it, stop and contact support with the `request_id`, so have the script log that value.

Count SDK retries when you pick the limit. By default, the SDK and the `ant` CLI resend failed requests, so one call can send the upload up to three times while your code sees only the last response. In the Python SDK, setting `max_retries` to `0` on the uploading client gives one request per call. The CLI has no option to turn retries off.